**Q: We're about to give our first agent real tools. How worried should we be, and what should be on the checklist?**

Anthropic's "Zero Trust for AI Agents" guide calls tool access one of the highest-risk surfaces in agentic deployments: when tool capabilities lack proper controls, a single compromised agent can cause widespread damage. Securing tool access is Phase 5 of the guide's agent implementation workflow, and it covers five controls:

- **Tool allow-listing** restricts agents to approved tools.
- **Capability restrictions** limit what a permitted tool can do.
- **Parameter validation** checks tool call arguments before execution.
- **Sandbox execution** provides containment when tools behave unexpectedly.
- **Approval escalation** pauses high-risk tool invocations for human review.